**What the advanced file analysis sandbox sees (Claude Desktop on 3P)**

The advanced file analysis sandbox, where Claude runs code in Chat in Claude Desktop on third-party (3P), sees the conversation's scratch directory as writable. It sees these read-only: attached files, the conversation's own transcript and saved tool results such as connector results, the memory in use, reference material bundled by the app, and, inside a project, the project's folders. Other user folders and other sessions' working directories or transcripts aren't visible. The conversation's own transcript and saved tool results can still include text that Claude read from the user's other chats and tasks.